**Waiting version: where its scan is, and what ends the wait**

A waiting version is a stored Claude Enterprise plugin version that is held back until its content scan allows serving. Its result is absent from the Plugins API plugin object, which reports only the served version's scan, so read the version itself. Two API actions cancel a wait: an upload that becomes the served version, and a successful request to set the served version. After an upload cancels it, the formerly waiting version is served only when someone chooses it.